**Q: Coming from Vertex AI habits, I was about to choose a location for Claude Models on Google Cloud (Anthropic managed). What should I put?**

Leave it alone. On this platform the location comes from `ANTHROPIC_GOOGLE_CLOUD_LOCATION`, its default is `global`, and `global` is where it should stay. In practice you can skip the variable and configure only your Google Cloud project ID and your Anthropic workspace ID. The beta SDK clients build the endpoint URL from those two values plus the location.

Be careful about carrying over Vertex AI settings in general. Google operates Vertex AI, with its own endpoints, request format and feature set, while Claude Models on Google Cloud (Anthropic managed) is the Claude API run by Anthropic and served from `claude.googleapis.com`.